**What kinds of teaching materials will I learn to make with AI in Anthropic's educator course?**

Four kinds are named in "AI Fluency for educators" on Claude Academy: lecture slides, study guides, in-class exercises, and assessments. You create them through collaboration with an AI, and that collaboration is grounded in the teaching context you have established. The course teaches you to capture this context in a reusable teaching context document covering your pedagogical values, your constraints, and your student profile. A study guide for your class, for example, would be developed against that description of your students and your approach to teaching.